**Does zero data retention cover Claude Fable 5.2? I figured it applied to any Claude model once an organization had it.**

It doesn't extend to this model by default. Claude Fable 5.2 (`claude-fable-5-2`) requires 30-day data retention, and so does Claude Mythos 5.2 (`claude-mythos-5-2`), which launched alongside it on November 9, 2026. Neither model is available under zero data retention unless Anthropic expressly authorizes it.

In practice, an organization operating under zero data retention can't count on using Claude Fable 5.2 or Claude Mythos 5.2 on those terms. It needs that express authorization from Anthropic, and without it the 30-day retention requirement holds for both models.